Spoken input is messier than typed input, which is why a person who dictates to Claude should check how Claude handled their words. Talking aloud is still a useful habit when a problem is tangled, paired with a request that Claude play back what it heard. Claude Academy teaches this habit and its caution in "Try speaking out loud," a lesson in AI Fluency for Scientists (beta).